**Q: Experienced with OAuth elsewhere. Our auth vendor's callback URL isn't ready yet. Publish the Sign in with Claude app now and register it afterward?**

Wait for the URL if you can. At publishing time you prove only the homepage's domain, and a redirect URI can sit on another domain, such as your vendor's. Once the OAuth app is live, a new redirect URI must be on a proven domain and sends the app back to review, unless the domain rules exempt it. One exemption covers URIs on `localhost`, `127.0.0.1`, or `[::1]`, which need no proof and start no review.

Settle the homepage's hostname before publishing too, because changing it on a live app limits sign-in to test users until Anthropic approves. Sign in with Claude is in beta.